**Competitor context in earnings-preview-single**

The earnings-preview-single skill, from the S&P Global plugin in Anthropic's financial-services repository, includes a writing guideline called competitor context. It tells Claude to frame a company's valuation relative to its peers when writing the earnings preview. The skill explains its reasoning with a price-to-earnings (P/E) multiple: "A 25x P/E means nothing without knowing peers trade at 20x or 35x."